**Q: My managed config for our third-party Claude Desktop deployment still sets `disableDefaultPlugins` to keep Anthropic's marketplace out. That's still the right way, correct?**

That is out of date. Claude Desktop v1.18286.0 (2026-07-02) removed the `disableDefaultPlugins` managed configuration key, which had no effect on third-party (3P) deployments anyway. The same release stopped adding Anthropic's default plugin marketplace automatically on those deployments, so there was no automatic addition left to block. Administrators who wanted plugin marketplaces were directed to provision them through `allowedPluginMarketplaces`, a managed configuration key marked beta in that release. Git repositories configured in `allowedPluginMarketplaces` appeared under the plugin Directory's Organization tab.